`"summarized"` is the value that Anthropic's inventory agent tutorial assigns to `display` within the Claude API's `thinking` parameter. With it, thinking blocks (the response blocks that hold Claude's reasoning) contain text that a program can print. In the Python SDK, with `claude-opus-5-6`, the argument looks like this:

```python
thinking={"type": "adaptive", "display": "summarized"}
```

The text is then available as `block.thinking` on blocks whose `type` is `"thinking"`.